**Error types in `session.error` for WAG connections**

The error type inside a `session.error` event identifies the cause when a Claude Managed Agents session fails to authorize while connecting to an MCP server through a workload authorization grant (WAG, beta). A grant is the short-lived JWT that Anthropic exchanges for an access token.

| Error type | Meaning |
| --- | --- |
| `mcp_authentication_failed_error` | The grant or the token was refused. |
| `mcp_connection_failed_error` | The token endpoint was unavailable. |